The credential in a request for a Claude skill version's zip archive reveals the platform it targets. An `api-key` header means Microsoft Foundry, and SigV4 signing means Claude Platform on AWS. A Bearer token appears in two cases: a gcloud access token for Google Cloud (Anthropic managed) and an Anthropic API key for the Claude API. Hostnames differ as well, yet all four examples end in `/v1/skills/$SKILL_ID/versions/$VERSION/content`, the path of the beta Download Skill Version Content endpoint.